**I'm fairly new to this. I have to shorten chats in my own code, and I use Claude Sonnet 5.5. What's the safest way that won't break its thinking blocks?**

Use simple compaction. Sonnet 5.5 has preserved thinking, meaning the Claude API checks each replayed thinking block against the history that produced it. When the chat grows too long, summarize it into one plain user message. Start the next request with that summary and the new user turn, and replay nothing older: no earlier turns and no earlier thinking. With no thinking left in the request, nothing can fail the check.

A variant such as "summarize the last N turns and drop the rest" also counts as simple compaction, provided nothing older than the summary is replayed verbatim.